**Watching a tool call take shape**

By default, the Claude Agent SDK hands you a tool call as a complete `AssistantMessage` once Claude has finished generating that block. To notice a tool starting, read its input piece by piece, and observe the call completing, turn on partial messages. The TypeScript option is `includePartialMessages`, shown below, and Python names it `include_partial_messages`.

```typescript
import { query } from "@anthropic-ai/claude-agent-sdk";

for await (const message of query({
  prompt: "Read the README.md file",
  options: {
    includePartialMessages: true,
    allowedTools: ["Read", "Bash"]
  }
})) {
  if (message.type === "stream_event") {
    console.log(message.event.type);
  }
}
```